**Can my app show something while Claude is still thinking, or do users have to stare at a blank screen?**

Your app can show progress during that wait. On Claude Platform, an application can stream a summary of Claude's thinking, meaning the reasoning that Claude does before it answers. You display the summary piece by piece as it arrives, and then you display the answer. The order on screen is summary first, answer second, so the user has something to read before the final response appears. Anthropic's thinking examples include one called "Streaming thinking summaries" that shows this pattern in use.